**Which IAM actions control user profiles on Claude Platform on AWS?**

*I'm writing a policy for a service that manages user profiles. What are the action names, and which endpoints do they cover?*

There are six, all under the `aws-external-anthropic` IAM service prefix:

| Action | Route |
| --- | --- |
| `CreateUserProfile` | `POST /v1/user_profiles` |
| `GetUserProfile` | `GET /v1/user_profiles/{id}` |
| `ListUserProfiles` | `GET /v1/user_profiles` |
| `UpdateUserProfile` | `POST /v1/user_profiles/{id}` |
| `DeleteUserProfile` | `DELETE /v1/user_profiles/{id}` |
| `CreateUserProfileEnrollmentUrl` | `POST /v1/user_profiles/{id}/enrollment_url` |

Updating a profile is a `POST` to the profile's own path. The enrollment URL route has a separate action, so a principal holding only `UpdateUserProfile` is not authorized for it. In a policy, write each name with its prefix, for example `aws-external-anthropic:GetUserProfile`.